Kenji manages releases for a desktop app. Changes headed for a release branch should take two people, while everyday work takes one, and he has been enforcing that by watching notifications. A Claude Approvals condition in `.claude/approvals.yml` can test the branch that a pull request targets with the fact `pr/base`. The branch pattern goes in single quotes inside the double-quoted condition.

```yaml
# under rules
  - purpose: "A change to a release branch takes two people."
    paths: ["**"]
    if: "pr/base = 'release/**'"
    verdict: { claude: comments, seats: 2 }
  - purpose: "Every change takes one person."
    paths: ["**"]
    verdict: { claude: comments, seats: 1 }
```

The second rule has no `if`, so it still applies when the condition is false. Conditions can also test the repository itself: `settings/repo_visibility` holds its visibility, which is `public`, `internal`, or `private`, as in `"settings/repo_visibility = public"`.